**Decision guide: does the Shippo plugin cover your shipping task?**

Shippo is a package-shipping plugin in the Claude marketplace (claude.com/marketplace/plugins/shippo). The questions below match common needs to the capabilities in its listing.

**Is it only for businesses?** No. The listing addresses people who run a store as well as people who just need to send a package.

**Do you need to choose among carriers?** Carriers are the services that transport packages, and comparing their prices is called multi-carrier rate shopping. Shippo compares live rates so that you can select the cheapest option or the best one.

**Do you need a shipping label?** Label generation is one of the plugin's functions. You can both buy and print labels with it.

**Is the package leaving the country?** Labels can be international as well as domestic, and customs declarations are included among the plugin's capabilities.

**Are you unsure about a recipient's address?** The plugin validates addresses and standardizes them.

**Do you want to know where a package is?** Tracking works across carriers.

**Is your data in a CSV file?** Batch processing from CSV files appears in the listing alongside rate shopping, labels, tracking, address validation and customs declarations.

**Are you juggling several carrier accounts?** This is the situation that the listing says Shippo addresses, by turning many carrier accounts into one simple conversation.